Membership and role can be granted together when someone in your Claude Platform organization joins a project's workspace. One Admin API request, sent with Admin API credentials, names the workspace, the user and a role such as `workspace_developer`. You can confirm the result by reading `user_id` and `workspace_role` from the object that comes back. The Anthropic Python SDK method for this is `client.organization.workspaces.members.add`.

```python
import anthropic

client = anthropic.Anthropic()

member = client.organization.workspaces.members.add(
    "wrkspc_01JwQvzr7rXLA5AGx3HKfFUJ",
    user_id="user_01WxYzAbCdEfGhJkMnPqRsTu",
    workspace_role="workspace_developer",
)
print(f"user_id: {member.user_id}")
print(f"workspace_role: {member.workspace_role}")
```